Asking for more tokens than a model permits and describing a tool with a broken schema look like unrelated mistakes, yet the Claude API reports them alike. Both are caught during parameter validation and come back as HTTP 400 with the type `invalid_request_error`. For the first, compare `max_tokens` with the limit of the specific model in use. For the second, inspect the schema in each tool definition. Retry logic has no effect here, since 400 errors are not retryable.